**Prototyped on the Claude API, shipping on a cloud**

A prototype uses adaptive thinking (Claude setting its own reasoning depth per request) through the Messages API on the Claude API. Production will run on Microsoft Foundry (hosted on Anthropic) or on Claude Models on Google Cloud (Google managed). Nearly any model from the prototype is still listed there, since those platforms match the Claude API roster in all but one entry. The model listed on the Claude API yet absent from both is Claude Mythos Preview.